**Explicitly requesting a retired model**

*Quick one on Claude Managed Agents: if I name a retired model myself, on the agent or just for one session, does the API allow it? And what about the reverse case?*

Neither form is allowed. In Claude Managed Agents (beta), a request that sets a retired model on an agent returns a 400 error, and so does a request that sets one in a session override, meaning a model that your code supplies when it creates a session.

The reverse case works. If the agent's own model is retired and you create a session with an override that names a supported model, the override replaces the retired model for that session. The replacement covers that session only, so update the agent itself for sessions created without an override.